Four of the six settings levels reported for a workspace's `model` and `reply_mode` carry identifiers in the Anthropic Terraform provider's `anthropic_beta_claude_tag_slack_workspaces` data source: `slack_channel`, `slack_grid_channel`, `slack_parent_channel` and `slack_workspace`. The remaining two have nested schemas with no attributes listed at all. Under both `items.sources.model` and `items.sources.reply_mode`, those two empty levels are `default` and `slack_default`.